**Q: Besides `BasicConstraints`, which extensions does my root need for an MCP tunnel in Claude Enterprise, and does the key identifier one really matter?**

Two more are required in your own certificate authority (CA) certificate. `KeyUsage` must include `keyCertSign` among its values, and `SubjectKeyIdentifier` must be present.

The identifier does matter. Its presence is a CA requirement in its own right, and it is also what server certificates are compared with. Any server certificate that you issue for the tunnel must carry an `AuthorityKeyIdentifier` that matches the CA's `SubjectKeyIdentifier`. If the root lacks the extension, the server certificate has nothing to match, so both certificates miss their requirements. Neither extension rule is limited to a single certificate option.